**Q: We're about to A/B test a new onboarding flow. What should we measure, and what else should we do with activation data?**

Measure the impact on retention, not just on activation rate. The metrics-review skill in Anthropic's product-management plugin gives that advice for A/B tests of activation flows, where activation rate is the percentage of new users who first experience the product's core value. Outside of tests, the skill advises tracking activation rate for every signup cohort and measuring time to activate, the span from signup to activation, noting that faster is almost always better. It also recommends building onboarding flows that guide users to the activation moment.